**`Authorization` is set on both my marketplace's `url` source and a plugin entry. Which one does Claude Code send with the archive download?**

The plugin entry's value. Claude Code sends one value for a header name that's set twice, following two rules:

- **Set on both the marketplace `url` source and the plugin's `marketplace.json` entry:** the entry's value wins.
- **Set in static `headers` and printed by a `headersHelper` command in the same place:** the command's value wins.

For example, if an entry lists `Authorization` in `headers` and its `headersHelper` script also prints `Authorization`, the download carries what the script printed. Setting headers on an entry and using `headersHelper` each require Claude Code v2.1.238 or later.